Deepak is a freelance photographer who thinks of questions at odd moments: on a train with only his phone, at his desk, or on a borrowed laptop with a browser. He wants an answer right away, and he is tired of explaining each time that he shoots food for restaurants and works alone.

Claude Chat covers this pattern. It starts instantly, so a passing question about how to word a quote needs no preparation. It is available across the Claude apps, meaning web, mobile and the desktop app, so he can use whichever device is at hand. It also remembers him across conversations through Memory, the feature that carries knowledge of the user from one chat to the next. For a larger job with a deliverable drawn from many files, Claude Cowork would be the better mode.